Both `store.pool_max_conns` and `store.event_poll_interval` tune how an individual self-hosted Claude Managed Agents server uses PostgreSQL, and both apply only with `store.backend: postgres`. The first caps the connections that one server's pool opens and can't go below `4`. The second sets how often the server asks the database for the latest events in the sessions that its clients are streaming. An event recorded by another server waits at most about one interval. The defaults, as they would appear in the settings file:

```yaml
store:
  pool_max_conns: 24
  event_poll_interval: 25ms
```